A detection engineer has two complaints: too many alerts prove to be nothing, and the weaker signals never get looked at. Anthropic measured the effect of CLUE Triage, the part of its CLUE platform in which Claude enriches and sorts alerts before analysts see them, and reported gains on both. Before CLUE Triage, roughly one in three alerts turned out to be false positives. Anthropic reported that the rate dropped to 7%, so analysts spend their time on signals that matter. It called broader coverage perhaps more important than speed. Lower-confidence signals previously went unexamined because there was no time for them. CLUE Triage processes every incoming alert with enrichment, and batch processing handles thousands of signals that would previously have been noise in a dashboard.